**Q: Grade 7 reading lesson, public-domain speech reproduced. Which student-facing documents does `k12-lesson-plan-creation` call for?**

Two. For reading and writing lessons in grades 3–12, Anthropic's `k12-lesson-plan-creation` skill tells Claude to emit a `student_materials` document. If the anchor text, the lesson's central reading, is reproduced, Claude is also told to emit a `source_packet` document. That packet contains just one thing, a reference that pulls the passage registered under `shared` in `lesson.json`:

```
from_shared:passage
```

The packet depends on reproduction. Teacher-supplied and copyrighted texts are not reproduced, so for those the condition for a `source_packet` is not met.